**Q: Am I right that the sample wording in the clinical-trial-protocol skill's FDA/NIH template lets researchers outside the study use the data afterward?**

Yes. In the example text for Section 10.1.4 of `FDA-Clinical-Protocol-Template.md` (anthropics/healthcare), the collected data are analyzed and stored at a Data Coordinating Center. After the study is completed, the de-identified, archived data are transmitted to and stored at a Data Repository "for use by other researchers including those outside of the study." Permission to transmit the data to that repository is included in the informed consent. The names of the Data Coordinating Center and the Data Repository are angle-bracket placeholders, and the passage is a guide that the writer customizes as needed.